**InvokeModel or Converse for Claude on `bedrock-runtime`**

The choice between the InvokeModel and Converse APIs on Amazon Bedrock's `bedrock-runtime` endpoint affects which Claude server tools an application can use. Converse does not support tool search, so an application that depends on it must call InvokeModel. Apart from that condition, tool search has GA status on Bedrock, matching Microsoft Foundry, Vertex AI, Claude Platform on AWS and the Claude API.